**How do I look up project tag keys from Python?**

*I just want to see which project tag keys my organization has. Is there a call for that in the Anthropic Python SDK, and can I add a new key the same way?*

You can read them, either all together or one at a time. Both methods sit in the beta namespace `client.beta.organization.apps.project_tag_keys`, where `client` is your SDK client:

```python
keys = client.beta.organization.apps.project_tag_keys.list(**params)
key = client.beta.organization.apps.project_tag_keys.retrieve(project_tag_key_id)
```

The `list` call sends GET /v1/organizations/apps/project_tag_keys and returns a `SyncPageCursor[BetaProjectTagKey]`. The `retrieve` call sends GET /v1/organizations/apps/project_tag_keys/{project_tag_key_id} and gives back a single `BetaProjectTagKey`. As for adding a key, the SDK lists only `retrieve` and `list` for the keys themselves, with no create, update or delete method.